Teammates keep asking Elif, a QA lead, what they are supposed to type after the slash command she wrote for Claude Code. Some leave out the value it needs, and others don't realize that a second value is optional.

The frontmatter field `argument-hint` addresses this. In a Claude Code user-invoked skill, which is a skill run as a slash command, this field in the settings block at the top of `SKILL.md` gives hints for the command arguments, and those hints are shown to the user. The example-command skill in Anthropic's anthropics/claude-plugins-official repository sets it this way:

```yaml
argument-hint: <required-arg> [optional-arg]
```

In that example, angle brackets surround the required argument and square brackets surround the optional one. Elif can follow the same pattern in her own file, replacing the placeholder words with names that describe what her command expects.